Plain HTTP calls are the house style at a small freight-quote company, where the team avoids adding vendor libraries. A developer there wants to run a Claude agent through AWS and has an empty account, no roles, and nowhere yet for the agent's tools to execute.

For Claude Managed Agents on Amazon Bedrock, which is in beta, the starting point is AWS's guide to Claude Managed Agents:

```text
https://docs.aws.amazon.com/bedrock/latest/userguide/claude-managed-agents-bedrock.html
```

It holds the integration details and covers three pieces of setup that come before any code: the AWS account, the IAM roles, and the sandbox, which is where the agent's built-in tools run.

The same guide serves his no-library preference. It links to a REST API reference, which is what a developer uses when calling the service without an SDK. Those requests go to Amazon Bedrock and are signed with AWS credentials.